# Worked Example: Looking Into a Member's Plugin

An administrator working with Anthropic's organization Plugins API comes across a Plugin that sits in a member's personal plugin marketplace. The member owns it, not the organization. The administrator has two questions: whom has it been shared with, and what does a given version contain?

**Whom was it shared with?** The installation settings endpoints do not fit this case, because listing, setting and removing installation settings apply to organization-owned Plugins. For a member-owned Plugin the matching call is List Plugin Shares:

```
GET /v1/organizations/plugins/{plugin_id}/shares
```

The result is the set of shares the Plugin's owner has given, and the latest grant comes first. Suppose the owner shared the Plugin with one colleague, later with an RBAC Group, and finally with every member of the organization. Those are the three kinds of recipient a share can have. The list would show the organization-wide share first, then the group share, and the share to the single colleague last.

**What does a version contain?** A Plugin holds versions, each made of uploaded files. Download Plugin Version Archive fetches one of them:

```
GET /v1/organizations/plugins/{plugin_id}/versions/{version}/content
```

The download is that version's `.zip` archive, delivered exactly as it was stored. One further point applies here because of where the Plugin lives. When the Plugin being downloaded comes from a member's personal plugin marketplace, the download can be recorded on the Compliance API activity feed.